**Q: I've been running a notetaker bot on Zoom's Meeting SDK for a while. My understanding is that from late February 2026 a signature alone won't get it into another company's meeting, but either of the two user tokens will do. Have I got that right?**

Yes, according to the Zoom plugin's Meeting SDK bot authentication guide in Anthropic's knowledge-work-plugins repository. Its timeline entry for February 23, 2026 says "OBF or ZAK required for external meetings." An OBF (On-Behalf-Of) token ties the bot to a specific user attending the meeting, and a ZAK (Zoom Access Key) token authenticates the bot as a Zoom user. Either one satisfies the requirement, but the guide warns that `zak` and `obfToken` are mutually exclusive in a join call, so pass only one. The JWT signature is still needed for every join.